A Claude Code channel server is an MCP server that runs on the same machine as Claude Code. Claude Code spawns it as a subprocess and communicates with it over stdio, meaning stdin and stdout. The server is the bridge between external systems and the Claude Code session, pushing their events to Claude. Channels are in research preview, and Team and Enterprise organizations must explicitly enable them.